**Q: I'm in HR, not legal. My understanding is that the employment-legal plugin is meant for people like me too. Is that correct?**

Yes. HR business partners are one of three roles that Anthropic's Employment Counsel Plugin (`employment-legal`, in the anthropics/claude-for-legal repository) is meant for. Their primary workflows are hiring review, handbook questions and first-line wage/hour Q&A.

The second role is employment counsel, whose primary workflows are termination review, policy drafting and wage/hour analysis. The third is the general counsel (GC), who is the escalation recipient for high-risk terminations and reductions in force (RIFs). Whichever role uses it, the plugin's README treats every output as a draft for attorney review.